Leila, an engineering manager, was migrating five services to a new logging library. She had five browser tabs open, one remote session per repository, and a spreadsheet to remember which had finished and which was stuck.

A Claude Code project replaces the spreadsheet. A project is one conversation in which Claude coordinates parallel cloud sessions on your repositories and reports back. Cloud sessions are Claude Code sessions that run on cloud infrastructure, and in a project Claude starts them and keeps track of them for you. Leila describes the migration in that single conversation and reads Claude's reports there instead of checking tabs.

The parallel work still has a cost. Cloud sessions share rate limits with all other Claude and Claude Code usage in her account, and running multiple tasks in parallel consumes those limits proportionately.